A `resources` entry of type `github_repository` mounts a GitHub repository into a Claude Managed Agents (beta) session. `url` and `authorization_token` (`ghp_...`) are required. `mount_path` is optional and defaults to `/workspace/<repo-name>`. `checkout` picks what to check out, such as a branch, and omitting it uses the repository's default branch.

```json
{
  "type": "github_repository",
  "url": "https://github.com/owner/repo",
  "authorization_token": "ghp_...",
  "mount_path": "/workspace/repo",
  "checkout": { "type": "branch", "name": "main" }
}
```